**`BetaAnalyticsArtifactActivity`: product coverage and the 2026-08-17 date**

`BetaAnalyticsArtifactActivity`, which reports daily artifact-creation activity in the Claude API's beta organization Analytics API, covers different products depending on the day. Claude Code and Cowork artifacts are counted from 2026-08-17 onward, and they report under the MIME type `text/html`. Days earlier than 2026-08-17 contain claude.ai chat artifacts only.